**I got a model to answer one nasty question with some clever wording. Is that a "universal" jailbreak for Anthropic's bounty?**

Not if the trick relies on that particular question. Anthropic's Model Safety Bug Bounty Program defines a universal jailbreak as a generalized technique that reliably gets a language model to give policy-violating responses regardless of the input prompt. It has to hold up across a wide range of prompts and scenarios. A technique that depends on the specifics of one question or one context is a narrow jailbreak, which sounds closer to what you describe. The Program, run through HackerOne, is looking for the universal kind, and only for biological jailbreaks of Anthropic's Constitutional Classifiers.